To show the right interface for wherever it is loaded, a Zoom App can map contexts to four UIs: a meeting UI for `inMeeting` and `inWebinar`, a dashboard UI for `inMainClient`, a Layers UI for `inImmersive` and `inCamera`, and a fallback otherwise. The partner-built Zoom plugin in Anthropic's knowledge-work-plugins repository does this by importing `zoomSdk` from `@zoom/appssdk` and requesting capabilities including `getRunningContext`, `connect`, `postMessage`, `onConnect`, `onMessage`, `shareApp` and `runRenderingContext` in `config()`. It then switches on `config.runningContext`.

```javascript
switch (config.runningContext) {
  case 'inMeeting':
  case 'inWebinar':
    initMeetingUI();
    break;
  case 'inMainClient':
    initDashboardUI();
    break;
  case 'inImmersive':
  case 'inCamera':
    initLayersUI();
    break;
  default:
    initFallbackUI();
}
```